Console output lets you check OpenTelemetry tracing of Anthropic Python SDK calls by reading each span as printed text. The printing setup wraps a `ConsoleSpanExporter` in a `SimpleSpanProcessor`, and the pair is added to the tracer provider. Register that provider first, then make the Claude API call whose span you want to see.

```python
from anthropic import Anthropic
from opentelemetry import trace
from opentelemetry.sdk.trace import TracerProvider
from opentelemetry.sdk.trace.export import ConsoleSpanExporter, SimpleSpanProcessor

provider = TracerProvider()
provider.add_span_processor(SimpleSpanProcessor(ConsoleSpanExporter()))
trace.set_tracer_provider(provider)

Anthropic().messages.create(
    model="claude-opus-5-6",
    max_tokens=1024,
    messages=[{"role": "user", "content": "Hello, Claude"}],
)
```